**My homemade checker for Anthropic's Access Transparency log parses every `verifier_key` in the keys response and only knows ECDSA. Is that safe to leave as is?**

Change it before February 5, 2027, when an ML-DSA-65 key starts signing checkpoints (the signed statements over the log's entries) and appears in `log_keys`. The transparency log is in beta, and a custom verifier needs two behaviors by that date.

First, skip any key whose `algorithm` you do not support, and do so before parsing its `verifier_key`. In Python, with `keys` holding the parsed JSON from `GET /v1/compliance/transparency_log/keys`:

```python
supported = {"ecdsa_p256_sha256"}
usable = [k for k in keys["log_keys"] if k["algorithm"] in supported]
verifier_keys = [k["verifier_key"] for k in usable]
```

Second, accept a checkpoint with more than one signature line, since checkpoints served from that date carry two.